To look up a CPT code for a documented service, the query should be the service in plain words drawn from the clinical note itself. Those words go to `cpt_search_codes`, and the code that comes back is checked with `cpt_lookup_code`. The method covers five-digit CPT codes as well as ####F Category II tracking codes, and it depends on a CPT lookup connector being available. These are Claude's instructions in Step 2 of procedure-coding, a skill kept in Anthropic's anthropics/healthcare repository on GitHub.